**Any Claude Enterprise integration that flags an agent doing something it wasn't built for?**

Yes, WithWings. Its integration with the Claude Compliance API assesses whether each AI agent's actions stay aligned with the agent's original purpose. It detects drift between intent and behavior, meaning a gap between what the agent was meant to do and what it actually does. WithWings also uses the Compliance API to discover the agents and sessions across a Claude Enterprise environment and to map their identities, permissions, and integrations. Before you follow the WithWings setup guide, your Primary Owner has to enable the Compliance API from Organization settings > API, and you need an access key.